Checking a batch of inbound agreements against a team's playbook can be delegated as a first pass. In the workflow Anthropic describes, every contract in the folder gets its own memo, with clause citations for the departures Claude identifies, and anything the playbook leaves uncovered is marked so that a person can review it. Anthropic offers this as one use of Claude Cowork.